**Backing up the prefix with the account ID**

Role ARNs are long, and a mistake in one can leave a Claude API federation rule matching something other than intended. An extra layer is available in Workload Identity Federation for AWS: require that the token come from one specific AWS account, in addition to whatever `subject_prefix` says. The account ID is found in `aws_account`, a field within the token's `https://sts.amazonaws.com/` claim, and the rule tests it through a CEL `condition`.